An operations manager at a small investment fund is asked to find out whether any comparable firm has put an AI tool in front of its whole staff, rather than leaving it to a few enthusiasts. One published case is Airtree, a venture capital firm that backs founders in Australia and New Zealand. Airtree has $2 billion in funds under management and a portfolio of 130+ companies, including Canva, Airwallex, and Linktree. In a customer Q&A with Anthropic, Airtree Partner Jackie Vullinghs described how the fund rolled out Claude Cowork across its teams and built it into shared firm infrastructure. The conversation was edited for length and clarity. It covers the friction that existed before the rollout, how staff were onboarded, the workflows in regular use, and the results the firm reported.